Screenshots holding sensitive information could be uploaded to the API, important data could be deleted or overwritten, and any application on the machine could be opened and operated. Nothing guards against these outcomes when an agent with full mouse, keyboard and screen control runs from Anthropic's macOS teaching demo for Claude computer use. For that reason, the caution block in the README of computer-use-best-practices, part of anthropics/claude-quickstarts, strongly discourages running the agent anywhere other than inside a virtual machine.